**Q: Asana writes are JSON, so I assume I can upload a PDF through the asana-api skill's `asana` helper like any other request. Is that so?**

No, uploads are an exception. `POST /attachments` uses `multipart/form-data`, not JSON. The `asana` helper sets a JSON content type, so the reference for the asana-api skill in Anthropic's claude-tag-plugins repository says to call `curl` directly:

```bash
curl "https://app.asana.com/api/1.0/attachments" \
  -H "Authorization: Bearer ${ASANA_TOKEN}" \
  -H "Accept: application/json" \
  -F "parent=TASK_GID" \
  -F "file=@-;filename=report.pdf;type=application/pdf" < /path/to/file
```

Here `parent` is the task's gid (its string identifier), and the file arrives on stdin under a plain name that you typed yourself. Set `type` to match the file, or use `application/octet-stream` if you are unsure.